A recruiter has written good instructions for a recurring task, but she does not know how to state when they should apply. The example templates in the create-cowork-plugin skill, from the cowork-plugin-management plugin in Anthropic's knowledge-work-plugins repository, all handle this in one place. Each `SKILL.md` opens with YAML frontmatter, a block between `---` lines, holding a `name` and a `description`. The description says when to use the skill and quotes trigger phrases that a user might say, such as "summarize this meeting", "review my changes" or "fix lint errors".

The `fix-lint` example shows the form:

```markdown
---
name: fix-lint
description: >
  Auto-fix linting issues in changed files. Use when the user asks to
  "fix lint errors", "clean up linting", or "auto-fix my lint issues".
---
```

The Markdown body below the frontmatter holds the instructions or reference knowledge, so her existing text goes there and her colleagues' usual phrasings go in the description.